Halfway through typing a hash, the developer of a dog-walking app stalls. She wants Claude to return a pet's name and whether it pulls on the leash, and she is unsure which parts of the description should be Ruby symbols and which should be quoted.

For structured outputs, which hold Claude's reply to a JSON schema, the Claude Ruby SDK takes a raw schema hash whose keys can be symbols. The values are strings, arrays and booleans. A type name is the string `"string"` or `"boolean"`, the `required` list is an array of strings, and `additionalProperties` takes the boolean `false`.

```ruby
schema = {
  type: "object",
  properties: {
    pet_name: { type: "string" },
    pulls_on_leash: { type: "boolean" }
  },
  required: ["pet_name", "pulls_on_leash"],
  additionalProperties: false
}
```

She sends it as `output_config: { format: { type: "json_schema", schema: schema } }`. Any nested object that she adds later also needs `additionalProperties: false`.